**Q: I have a `PermissionRequest` hook that answers permission prompts for me in Claude Code. I assumed it could answer all of them, but now some prompts reach me anyway, and a `claude -p` job was refused. Is the hook broken?**

Probably not. Claude Code 2.1.361 (January 6, 2027) narrowed what these hooks can answer. After that release, a `PermissionRequest` hook answers only for ask rules and `PreToolUse` hooks that come from its own settings level or below.

For a request outside that range, the hook doesn't decide. You're asked yourself, or, when the run is `claude -p`, Claude Code refuses. To diagnose your case, compare the settings level where the `PermissionRequest` hook is defined with the level of the ask rule or `PreToolUse` hook that triggered the request.